Upgrading to Team in place, moving a personal Claude account to an organization, closing that account with the Start fresh option, and having it close at a domain claim deadline all lead to a refund of remaining pay-as-you-go credits. The refund covers only credits bought directly from Anthropic, never those already spent. These four cases depart from the usual no-refund rule, which holds even on cancellation or account deletion, for usage credits on Pro, Max, and Ultra plans.